**How do I audit, and later adjust, which workspaces a Claude federation rule can mint tokens in?**

Use the rule's workspaces subresource in the Admin API, with an `org:admin` OAuth token:

```
GET    /v1/organizations/federation_rules/{rule_id}/workspaces
POST   /v1/organizations/federation_rules/{rule_id}/workspaces
DELETE /v1/organizations/federation_rules/{rule_id}/workspaces/{workspace_id}
```

`GET` returns the full set, `POST` adds a workspace, and `DELETE` removes the one named in the path.

The starting point was fixed when the Workload Identity Federation rule was created. A create request has to include one of two things: `workspace_id`, which enables the rule in that workspace right away, or `applies_to_all_workspaces: true`. Remember too that the service account the rule targets must be a member of a workspace before federated tokens can act in it.